**Q: I assumed every plugin marketplace in Claude Code keeps itself updated out of the box. Isn't that right?**

No, the default depends on the marketplace. When no `autoUpdate` value is set for it, Claude Code turns auto-update on for Anthropic's official marketplaces such as `claude-plugins-official`, and on for marketplaces added from claude.ai. It is off for `knowledge-work-plugins` and `first-party-plugins`, and off for most other marketplaces. These defaults are only the fallback: an `autoUpdate` value on the marketplace's `extraKnownMarketplaces` entry in a settings file, or on its `known_marketplaces.json` entry, takes priority. You can change the behavior with the auto-update toggle under `/plugin` **Marketplaces**.